**Q: We have a test suite that grades every patch Claude writes. Can that help lower our API bill?**

Yes. Tests, a checker or a validator give you a usable failure signal, and that allows a two-pass approach. Run every task at a low effort setting, grade the results, and re-run only the failures at a higher setting. Effort is set with `output_config.effort` on Claude models that expose it, and it scales thinking and tool-call depth.

In Anthropic's coding runs, this approach held the pass rate of running everything at the higher setting, or slightly beat it, for a little over half the cost. That figure includes the cheap attempts that failed. It is a directional result, so confirm it on your own eval, and note that the method depends on having a usable failure signal.